Putting the same tag or material on several Etsy listings, or adding seasonal tags, is a bulk job that one Claude marketplace skill covers. It can add tags to many listings, clear all of their tags, or set their materials, and it does so with a preview and approval. That skill is bulk-edit-tags, included in the plugin Bulk Edit Listings for Etsy.